**Seeing an element snippet in your own terminal with a Claude Code mod**

A fragment such as `Text({ bold: true, children: ['bold'] })` describes one element, so it needs a host mod around it before anything appears. The host's `ui.render` handler in `register.js` returns the element to draw, and the fragment goes right after that `return`:

```javascript
return Text({ bold: true, children: ['bold'] })
```

After saving, rerun the mod's command, `/gallery` in the sample mod. The samples in Claude Code's interface gallery for mods are all snippets of this kind, each covering a single element with its nested content.